**How to upload a new Plugin version with cURL (Claude Enterprise Plugins API)**

These steps add a version to a Plugin that your organization owns. They work for Claude Enterprise organizations only, not for Claude Platform (Claude Console) organizations or those with HIPAA readiness enabled. The Plugin must be in a `manual` marketplace, since a Plugin synchronized from a repository gets its versions from that repository.

1. Put an Admin API key that has the `write:plugins` scope in `ANTHROPIC_API_KEY`.
2. Set `PLUGIN_ID` to the Plugin's ID, which begins with `plugin_`.
3. Prepare the files. They must include the manifest, `.claude-plugin/plugin.json`, whose `name` equals the Plugin's `name`. A single `.zip` or `.plugin` archive can hold them all.
4. Send the request:

```bash
curl https://api.anthropic.com/v1/organizations/plugins/$PLUGIN_ID/versions \
    -H 'Content-Type: multipart/form-data' \
    -H 'anthropic-version: 2026-10-21' \
    -H "Authorization: Bearer $ANTHROPIC_API_KEY" \
    -F 'files[]=@/path/to/file'
```

The `anthropic-beta: ce-plugins-2026-09-01` header is accepted but optional; a request that omits it, like this one, has to send `anthropic-version`.

5. Confirm success. HTTP 200 comes with a JSON object whose `type` is `"plugin_version"`. Its other fields are `id`, `plugin_id`, `display_name`, `description`, `manifest_version`, `release_notes`, `components`, `content_scan`, `reach`, `created_at` and `created_by`.
6. Keep the two identifiers apart. `id` names the new version and `plugin_id` names the Plugin it belongs to. A sample response pairs `pluginver_01KaZmQpRsTuVwXyZ2b4c6d8` as `id` with `plugin_01JyHfbRkZvD1gW7oTqXc3Ne` as `plugin_id`, so there the `pluginver_` prefix marks the version.
7. Read the Plugin back to see which version it serves. The new one is served to members unless the served version has been pinned.